**An email that waits forever on a summary**

A ski resort's operations tool has agents analyze a season of lift logs, then emails whatever summary the main agent writes. The code blocks until that summary appears and has no other exit.

The analysis is a workflow run in Claude Managed Agents (beta): one execution of a program that the session's agent wrote to run many agents. When the run ends, the session's agent normally gets a turn to read what the run did. From there it can answer the user or start another run.

The email code needs to allow for two things. The agent's turn may produce a follow-up run instead of a summary, perhaps a closer look at one lift. There are also cases where the turn comes later or doesn't come at all. The tool should watch the session's event stream for the run's end and not assume a reply follows immediately.